Henrik writes the text for an insurance quote form. Testers tell him that a field turns red without saying what went wrong, that some boxes have no caption, and that tabbing into one menu makes the page jump. He wants to know which rules these break. The accessibility-review skill, in the Design plugin of Anthropic's knowledge-work-plugins repository, lists three criteria under Understandable in its WCAG 2.1 AA quick reference, and they match his three reports.

Criterion 3.3.1 is error identification, which means describing the error. Criterion 3.3.2 calls for labels or instructions for inputs. Criterion 3.2.1 calls for predictable behavior on focus, with no unexpected changes. The quick reference ends with one more heading, Robust, which has a single entry: 4.1.2, a name, role and value for all UI components. Henrik can cite these numbers when he reports the problems.